Claude for iOS has an in-app route for cancelling a Pro, Max, or Ultra subscription that was bought through the iOS app. Open the side menu and tap the gear or your initials at the bottom. Tap "Billing", select "Manage subscription", and follow the prompts for cancellation. Doing this at least 24 hours before the next billing date avoids a charge for the next billing period.